**Any sample servers for trying tasks in the MCP Inspector, both eras?**

The Inspector repository's composable test servers include one config per era: `test-servers/configs/tasks-legacy-http.json` for legacy (before MCP revision 2026-07-28) and `test-servers/configs/tasks-modern-http.json` for modern. The modern config serves two tools, `modern_task` and `modern_input_task`.

Clone the repo, build the test servers, then start one from the repo root:

```bash
git clone https://github.com/modelcontextprotocol/inspector
cd inspector && npm install && npm run build
cd clients/web && npm run test-servers:build && cd ../..
node test-servers/build/server-composable.js --config test-servers/configs/tasks-modern-http.json
```

Add the URL printed on stderr as a server; the port can differ from the config's if that one is in use. Set Protocol Era to match the config, remembering that `legacy` is the default.